**When a gateway refusal affects every Claude Desktop message**

A refusal with any status apart from 400 or 422 can turn a single-feature gap into one that touches all messages in a third-party (3P) Claude Desktop deployment. This happens when the thing that the LLM gateway refuses is the set of headers and fields used for tool search. The feature that normally depends on them is MCP tool search, and accepting the tool search headers and fields is one of the requirements to check before rollout.